`ask-before-running rules with no command-line form` is a reason that Claude Code gives for refusing a `/tui` renderer switch. A permission update from a hook or SDK caller added ask rules alongside the rules that Claude Code passes back to the restarted process as `--allowed-tools` and `--disallowed-tools`. No flag exists for ask rules, so the restart can't carry them over, and Claude Code leaves the session unchanged.